An operations lead who supports an acquisitions team wants to know what data Claude will look up before it profiles a takeover candidate, and what happens when a lookup comes back half empty.

The Corp Dev (corporate development) reference of the tear-sheet skill, in the S&P Global plugin in Anthropic's financial-services repository, sets a plan of six queries:

1. Target profile
2. Financials
3. Segments and customers
4. Relationships and competitive landscape
5. Valuation and peers
6. Ownership, data permitting

Each query feeds a part of the tear sheet. The first supplies the header and the Business & Product Overview, for example, and the fourth supplies the Strategic Fit Analysis and Ecosystem Map. The six queries are a starting point: the skill tells Claude to break them apart and follow up if results are incomplete. The ownership query depends on the data being available.